**Is the "1.0.0" on `@anthropic-ai/sdk` related to the date-style Claude API version, or are those independent numbers?**

They are linked through the SDK's major version. Every request to the Claude API uses an API version, and the Anthropic TypeScript SDK sends the one that was current when its major version was released. Version 1.0.0 of the SDK is the first to use API version `2026-10-21`.

In practice, a TypeScript project moves to a new API version by upgrading `@anthropic-ai/sdk` to a new major version. Updates within the same major version leave the API version unchanged. Anthropic's guide "Migrating to API version 2026-10-21" explains how to upgrade to that version.